**`$.ui.ask` in a `tool.call` hook**

`$.ui.ask` takes a question and an array of labels; awaited in a Claude Code mod's `tool.call` hook, it holds the tool call until the user decides. The safe pattern defaults to `'Refuse'`, wraps the call in `try`/`catch`, and denies unless the answer is `'Run it'`. After `next(e)`, the usual permission check still runs.

```javascript
on('tool.call', { tool: ['Bash', 'Monitor'] }, async ($, e, next) => {
  let answer = 'Refuse'
  try {
    answer = await $.ui.ask('Run this command? ' + e.command, ['Run it', 'Refuse'])
  } catch {
    // dismissed, or nobody to ask
  }
  if (answer !== 'Run it') {
    return { deny: 'The user declined this command. Ask before trying a different approach.' }
  }
  return next(e)
})
```